Midway through moving to a new Mac, a QA engineer sees a second dialog full of commands and recognizes only some of them. Her export file from Claude Desktop on third-party (3P) contains local MCP servers, and the import dialog lists up to five of them with their commands.

Clicking **Add** makes Claude Desktop try to start all the listed servers right away, so it should be clicked only when every command is recognized. If a message then says that a server couldn't start, the user closes it and finishes the import.

Because two commands are unfamiliar, she clicks **Don't add**, and the rest of the import continues. Servers that the last screen lists under **Local MCP servers not imported yet** are brought in by importing the same file again. The programs that the servers run don't move with the export, and each command keeps the old device's paths.